**One request with both reasoning and tools**

Ingrid coordinates volunteers for a cycling festival and codes on weekends. She has one script in which Claude calls a weather function and another in which it reasons about a plan, and she copies text between the two by hand.

A single Messages API call on Claude Sonnet 5.5 can combine adaptive thinking with tools. In the Anthropic Python SDK, where `tools` is her list of tool definitions and `user_message` is a dictionary with `role` and `content`:

```python
response = client.messages.create(
    model="claude-sonnet-5-5",
    max_tokens=16000,
    thinking={"type": "adaptive", "display": "summarized"},
    output_config={"effort": "xhigh"},
    tools=tools,
    messages=[user_message],
)
```

`thinking` turns on adaptive thinking and asks for a readable summary, `effort` sets how hard Claude thinks, and the generous `max_tokens` leaves headroom because thinking tokens count toward it. No beta header is needed for thinking between tool calls. Follow-up requests must return earlier assistant content unchanged.